**I assumed that once the review agent finds a bug in a function, it treats that function as done and moves on. Is that how the claude-quickstarts PR review crew's again.md prompt works?**

No, the prompt asks for the opposite. `prompts/again.md` is the second-pass prompt in the pr-review-crew quickstart of anthropics/claude-quickstarts, and it sends the agent back to the places where it already found something. The instruction applies to each changed function or branch and reads:

```text
where you found one fault, look there for a second, different one
```

Two details matter in that wording. The agent searches the same function or branch where the first fault turned up, and the fault it is looking for has to be a different one, so restating the first finding does not satisfy the instruction.